The Eraser listing in the Claude marketplace names three things a user can do once Eraser is part of their AI workflow. First, the user can describe a system in natural language and have their agent generate a complete diagram of it. Second, rich technical docs can be created from code or from conversations. Third, the user can manage files across their Eraser workspace. These capabilities are as the listing itself states them.